An installation attempt that crashed weeks ago left pods behind, and a florist-delivery network's engineer finds them still listed while cleaning up a breached link to Claude. They belong to a failed setup Job of the MCP tunnel stack for Claude Enterprise. When that Job or its pods remain after the Secrets are deleted, one command removes the Job and its objects:

```bash
kubectl delete job,sa,role,rolebinding,netpol -n mcp-tunnel \
  --field-selector metadata.name=mcp-tunnel-setup
```

The field selector matches objects named `mcp-tunnel-setup`. If the install has another name, use it in place of `mcp-tunnel`.

On Argo CD, an object can stay even after this. In that case, remove its `argocd.argoproj.io/hook-finalizer` finalizer, for example with `kubectl edit`. Running `kubectl -n mcp-tunnel get pods,secrets` should show nothing from this install except renewal pods that stay on Argo CD.